"If I can't shorten old lookups myself, how do I keep this conversation from ballooning?" The question comes from a developer whose ski-resort operations agent, running on Claude Fable 5.2, pulls lift and snowmaking logs through a whole shift.

The answer on the Claude API is server-side compaction, which summarizes a long conversation so the agent stops carrying its whole history. Claude Fable 5.2 has preserved thinking: if application code edits an earlier tool result, the thinking blocks after it become invalid and the request can get a 400 error. Server-side compaction doesn't count as rewriting a tool result, so it takes the place of a hand-written prune. Server-side context editing, which clears stale tool results, doesn't count as a rewrite either.

One caution remains. Turns kept after a compaction's summary have their own rules about thinking blocks, and the request can still fail.